In her hand-written loop for a form-filling bot, Aisha added a `break` as soon as one browser action failed. The remaining actions were skipped as intended, but her results list now has fewer entries than the calls the model made.

When the beta browser toolset (`browser_toolset_20260801`) of the Anthropic TypeScript SDK is used without the tool runner, skipping is correct: after an `is_error` result, the turn's later browser actions must not run. However, a skipped `tool_use` still needs a result. Instead of breaking out, Aisha keeps looping and adds an error result for each skipped call:

```ts
const { id: tool_use_id, toolset_name } = use;
results.push({
  type: 'tool_result',
  tool_use_id,
  toolset_name,
  is_error: true,
  content: 'Not executed: an earlier action in this turn failed.',
});
```

The `tool_use_id` is the skipped block's `id`, and `toolset_name` is copied from that same block.